A medical biller has a claim carrying four diagnosis codes and wants to catch a mistyped or unbillable one before sending it. The ICD-10 MCP connector, a set of tools for diagnosis codes, provides `icd10_validate` for this check. The Healthcare MCP Tool Reference in Anthropic's Prior Authorization Review Skill, part of the `anthropics/healthcare` GitHub repository, says of it: "Use for pre-submission claim validation."

`icd10_validate` checks codes for two things, correctness and billability, meaning whether the code can be billed. It accepts one or more codes, so the biller can check all four together before the claim goes out. For fuller information about any single code, including its description, chapter placement and coding guidance, the same connector has a separate tool, `icd10_get_details`.